Claude had been following up on Mei's open pull request all morning. She then made local commits, one of which added `password.txt`, and asked from her terminal to send them up. Nothing was pushed, and the follow-up ended.

In a terminal, when a pull request is already open, Claude Code's `/ship` command can print `Nothing pushed` or `Nothing committed or pushed` with a sentence about unpushed commits. It means that `/ship` didn't push those commits, for example because a file in them has a name such as `password.txt`. No watch (Claude's ongoing work on the pull request) starts, and a running watch on that pull request in this session ends.

If the commits should go up, Mei runs the `git push` line in the message. If not, she takes the file out of every unpushed commit. Then she runs `/ship` again.